# Briefing for an engineering manager: approving an upgrade to the 5.2 models

Before signing off on a move to Claude Fable 5.2 or Claude Mythos 5.2, ask the team for three things.

**Proof of access, if the target is Claude Mythos 5.2.** `claude-mythos-5-2` is the counterpart to Claude Fable 5.2 for organizations that Anthropic has verified through its verification programs. The Cyber Verification Program is one example. A team on Claude Mythos 5 should confirm that the organization can use Claude Mythos 5.2 before anyone edits a model ID.

**A budget built on the new list prices.** The two new models are priced alike, as were the two they succeed:

| USD per million tokens | Claude Fable 5, Claude Mythos 5 | Claude Fable 5.2, Claude Mythos 5.2 |
|---|---|---|
| Input | $10 | $8 |
| Output | $50 | $40 |
| Prompt cache read | $1 | $0.20 |

Input and output each fall by 20 percent. Cache reads drop to one fifth of the earlier price, so workloads that lean on the prompt cache see the larger proportional change. These cache figures belong to these four models only.

**Time for measurement and prompt review.** List prices don't settle what the application will spend. After the switch from Claude Fable 5 to Claude Fable 5.2, the team needs a fresh baseline for cost and latency. It should also rerun its effort sweep, which compares effort levels (how deeply the model thinks) on the team's own evals. System prompts, skills, and other instructions were written for earlier models and need checking when they are carried over. The move from Claude Mythos 5 to Claude Mythos 5.2 calls for the same work.